Looking for savings, a procurement manager proposes switching off the skill with the largest dollar figure and booking that whole amount as a reduction next quarter.

The figures, from the Claude API's beta Get Skill Usage endpoint, don't support that calculation. Both `estimated_overage_spend` and `attributed_list_price` measure the requests or messages that involved a skill, not the skill's incremental cost. The same request would still have cost something without the skill active.

The amounts do work for quarterly totals. Both are addable across days, and date-range rollup mode returns the window's sum. On a Claude Enterprise plan, with an API key that has the `read:analytics` scope, this request covers July through September 2026, because `ending_date` is exclusive:

```
GET /v1/organizations/analytics/skills?starting_date=2026-07-01&ending_date=2026-10-01
```

The manager can report each sum as the amount tied to work in which the skill took part.